Open the stream first, then start the work. That order decides whether a Claude Managed Agents (beta) client sees a response build up live. A connection established after the model request has begun gets no preview text for the event in flight, even when it passes `event_deltas[]`, and the fragments it missed cannot be requested again. The rule is a limitation of event deltas, which go only to an opted-in connection while it is open.